**Q: We run SSO with just-in-time provisioning on our Claude Enterprise org. I assumed I could switch on organization discovery alongside it as a second way in. Can I?**

No. Organization discovery, the feature that lets people signing up for Claude with a work email find and join their company's organization, is not available to Team or Enterprise organizations that have single sign-on (SSO) enabled. The feature doesn't apply to your organization, and your existing provisioning settings, including just-in-time provisioning, remain unchanged.

The two can't run together. If you want to enable organization discovery, SSO must be turned off first.